A managing partner preparing for a partners' meeting expects someone to ask how confidential lawyer-client communications are treated once Claude is in use. He wants Anthropic's stated position.

The CIO FAQ in Anthropic's Claude for legal adoption roadmap says that attorney-client privilege protection "rests on access control and data handling." It names three elements. Connectors in Claude Cowork honor the access controls already configured in the firm's DMS (document management system) or matter management system. Anthropic does not train on customer data. Enterprise plans support custom retention. The FAQ adds a part that belongs to the firm: those working with privileged content typically pair these measures with firm-defined policies on which matters and document types can be processed. He can present the three measures and then propose drafting such a policy.